**"Client-side" and "server-side" checks in Auto mode announcements**

*New admin here. An announcement about Auto mode talks about client-side checks and server-side checks, and I can't tell which one is going away. We use Claude Desktop on 3P with the Claude API.*

The two terms name the two possible reviewers of Claude's actions in Auto mode. "Client-side checks" refers to the built-in safety check in Claude Code, which runs Claude Desktop's sessions. It reviews actions when your model provider doesn't. "Server-side checks" refers to the review that your model provider performs when a session asks for it.

The client-side one is what goes away: the built-in safety check ends for every organization on February 16, 2027, at 10 AM Pacific Time (18:00 UTC).